# How to show context usage and cache state in a Claude Code status line

A Claude Code status line script gets JSON session data on stdin, and whatever it prints appears in a bar at the bottom of the interface. This Bash script, which needs `jq`, reports context and prompt cache state.

```bash
#!/bin/bash
input=$(cat)
used=$(echo "$input" | jq -r '.context_window.used_percentage // 0')
size=$(echo "$input" | jq -r '.context_window.context_window_size')
over=$(echo "$input" | jq -r '.exceeds_200k_tokens')
hit=$(echo "$input" | jq -r '.prompt_cache.hit_ratio // empty')
line="ctx ${used}% of ${size}"
[ "$over" = "true" ] && line="$line | over 200k"
[ -n "$hit" ] && line="$line | cache hit $hit"
echo "$line"
```

1. **Take the ready-made percentage.** `context_window.used_percentage` is pre-calculated, `remaining_percentage` is 100 minus that value, and `context_window_size` is the maximum window in tokens.
2. **Add raw counts if wanted.** `context_window.total_input_tokens` and `total_output_tokens` are the tokens currently in the window as of the most recent API response. The input count includes cache reads and cache writes. `context_window.current_usage` holds the token counts from the last API call.
3. **Treat the 200k flag separately.** `exceeds_200k_tokens` is true when input, cache and output tokens of the most recent API response together exceed 200k. That threshold is fixed, whatever the window's actual size.
4. **Guard the cache segment.** `prompt_cache` carries statistics for the main conversation, including hit ratio, misses and whether the cache is warm. It requires Claude Code v2.1.251 or later and is absent until the main conversation's first API response, which is why the script uses `// empty`.